A quality engineer searches four exports for one bracket and finds it spelled differently in every file. The join-keys reference in the Claude for Manufacturing plugin's `data-consolidate` skill illustrates this drift with an example part. The ERP (enterprise resource planning) item master writes it `PN-4471-B`. The production export from the MES (manufacturing execution system) writes `4471B`. The quality inspection export has `4471-B Rev 2`, and the maintenance spares list has `Bracket, Upper, 4471`. All four name the same part. Only the first three can be joined, since the spares list uses a descriptive name, and none of them match as-is. The engineer's three joinable forms need normalizing before any join will find them.